**Steps for a `pause_turn` response**

`pause_turn`, the Claude Messages API stop reason for a server-tool loop that hit its iteration limit, is resolved with one more request. For requests that do not enable the Resumable Messages beta:

1. Keep all earlier messages.
2. Append the paused response's `content`, unchanged, as an `assistant` message.
3. Pass the same `tools` as in the paused request.
4. Send it with the `assistant` message last; no user message follows it.

Requests that enable Resumable Messages continue with a resumption token instead.